Silently wrong settings awaited any new deployer of Anthropic's long-horizon coding agent demo who forgot to override four variables. The runtime ID, execution role ARN, VPC and GitHub repository all defaulted to those of the original deployment through `?=` assignments such as:

```makefile
VPC_ID ?= <ORIGINAL_VPC_ID>
```

LEARNINGS.md in the archived riv2025-long-horizon-coding-agent-demo repository traced the problem to the Makefile defaults for `AGENT_RUNTIME_ID`, `EXECUTION_ROLE_ARN`, `VPC_ID` and `GITHUB_REPO`.